Crossing from a Claude 5.5 or earlier model to a newer one is opt-in for Claude API requests with a schema under the server-side fallback beta. Name the model later than Claude 5.5 in `fallbacks` and it is tried under its own rules, rarely stopping with `schema_enforcement_failed`. Beware one combination: a strict server tool other than code execution plus such a listing yields a 400 error. Leave the choice to the API and those later models are skipped, so the refusal can be final. That skipping behavior belongs to `fallbacks: "default"`.